**How do I start speaking a prompt in Claude for Word?**

*Total beginner with the add-in. Where do I click to use my voice, and how can I tell it's actually hearing me?*

Look at the right side of the chat input in Claude for M365 and click the microphone icon. Two things change once dictation starts: the placeholder text switches to "Listening..." and the microphone button highlights. When you see those, begin speaking your prompt. The steps are the same in Claude for Excel, PowerPoint, Word, and Outlook. Dictation works only in the desktop versions of those applications and only for organizations using direct Claude authentication, so it isn't available in Office on the web or through a third-party platform.